Leaving a Claude Desktop Code session idle for a long time does not cost it its worktree; the app keeps the worktree until the session is archived. If a developer made a worktree under `.claude/worktrees` personally, or the Claude Code CLI created it there, the app does not delete it at all. Both guarantees came from the revised worktree cleanup in v2.16120.0, released on 2026-09-29.